A contractor inherits a shell script that Claude Code runs automatically when certain events fire. The previous author printed a JSON object with instructions and then, to be safe, also exited with code 2. The contractor wants the script to behave predictably.

Such a script is a Claude Code hook, and a hook should use one signaling approach. One option is exit codes alone: exit 2 signals "stop, don't do this" on events that can be blocked. The other option is structured control: exit 0 and print a JSON object to stdout. Mixing them can change the outcome. For example, a hook that exits 2 and also sets `continue: false` can get a result that differs from the normal exit 2 behavior for its event.

The contractor keeps the JSON and changes the exit code to 0:

```bash
echo '{ "continue": false, "stopReason": "Build failed, fix errors before continuing" }'
exit 0
```